# Worked example: removing one service account from three workspaces

An administrator wants a service account out of three workspaces and uses the Claude API's beta Delete Service Account Workspace Member endpoint, authenticated with an OAuth access token from `ant auth login --scope org:admin`. Each call puts a `workspace_id` and the same `service_account_id` into the path `/v1/organizations/workspaces/{workspace_id}/service_accounts/{service_account_id}` and uses the DELETE method.

**Workspace one: active, not the default.** The service account is a member, and the call returns 200. The body has `type: "service_account_workspace_member_deleted"` along with the `svac_...` service account ID and the `wrkspc_...` workspace ID from the request. The administrator accidentally runs the command twice. The second call also returns 200, because the endpoint is idempotent and does not treat an already removed membership as an error.

**Workspace two: the default workspace, with an explicit membership row.** The call deletes the row, and the service account reverts to the implicit `workspace_user` membership, which is the default-workspace membership that applies without a row. The service account is still a member. A second attempt now targets that implicit membership, so it returns 200 and leaves the membership in place.

**Workspace three: archived.** The call fails with HTTP 400, the status this endpoint gives for archived workspaces.

| Target | Status | Result |
|---|---|---|
| Active non-default workspace | 200 | Membership removed |
| Same request repeated | 200 | Already removed, no error |
| Default workspace, explicit row | 200 | Reverts to implicit `workspace_user` |
| Default workspace, implicit membership | 200 | No-op, membership persists |
| Archived workspace | 400 | Request rejected |

Of the three workspaces, only the first ended with the service account removed.